This `client.beta.sessions.create()` call in the Python SDK uses `agent_with_overrides` to start a Claude Managed Agents session with two of the agent's settings changed:

```python
session = client.beta.sessions.create(
    agent={
        "type": "agent_with_overrides",
        "id": agent.id,
        "model": "claude-opus-5-6",
        "system": None,
    },
    environment_id=environment_id,
)
```

No `version` is given, so the base is the agent's latest version. `model` is replaced with `claude-opus-5-6`, and `None` clears the system prompt. `tools`, `mcp_servers` and `skills` are omitted and come from the agent.